**Q: I've barely messaged Claude Duet this week, yet I'm hitting my Claude usage limits faster than before. I thought only my own messages counted?**

More than your messages count. Claude Duet (research preview) uses your plan's limits, and the work it does in the background counts too. That includes the morning brief, its daily message about the most important items in your email and calendar, and its check-ins on your connected apps. As a result, you may reach your limits sooner than you would with chat alone. Larger tasks, like building a financial model or a deck, also use more of your plan's limits than a quick request does. The help center explains pricing and usage limits.